Checking which rate limits apply to your Anthropic organization is a read operation in the Claude Admin API. The quickest route from a terminal is `ant beta:organization:rate-limits list`. Python code gets the same report from `client.beta.organization.rate_limits.list(model=..., group_type=...)`, where `model` and `group_type` are the keyword arguments. Without an SDK, send `GET /v1/organizations/rate_limits` over HTTP.